**What do I have to handle if I stream from the Claude API without an SDK?**

*We call the Messages API over raw HTTP with `"stream": true`. What sequence should our client expect?*

Anthropic's recommendation for streaming mode is to use a client SDK. A direct integration is possible, but processing the server-sent events becomes your job. The response is built in this order:

1. One `message_start` event opens the stream.
2. Content blocks follow, possibly several. Each has a `content_block_start`, potentially many `content_block_delta` events, and a `content_block_stop`.
3. At least one `message_delta` event comes next.
4. A `message_stop` event ends the stream.

Expect `ping` events mixed in along the way. Your client should also be ready for `error` events and tolerate event types that it doesn't recognize.